The communications coordinator at a community theater has a season announcement email whose layout and wording the director has approved. The theater uses Poptin, and she wants the email in a form she can bring into it.

That step belongs to `prepare-poptin-campaign`, a skill in the Email Design & Copy - Automations.app plugin for Claude. It turns approved email HTML and copy into a Poptin Campaign import package. One condition applies: the skill does this only after the user opts in, so the coordinator has to agree first. The skill also verifies whether a connected Poptin MCP, the Poptin connection available to Claude, supports the requested draft action. Support is checked, not assumed, even when such a connection exists.